**I've made the Claude SAML app in Google Admin and now it wants "service provider details." What goes in those fields?**

Four fields matter on that step of the Claude custom SAML app:

- **ACS URL:** the value shown in the WorkOS setup flow in your Claude organization's settings.
- **Entity ID:** also taken from the WorkOS setup flow.
- **Name ID format:** EMAIL.
- **Name ID:** Basic Information > Primary email.

Click "Next" when they're filled in. This is the standard setup for Google Workspace single sign-on on Claude Team plans, Enterprise plans, and Console organizations. Name ID points elsewhere if you later change your email domain without directory sync (SCIM), in which case it moves to a custom user attribute.